**Q: I count three different ways to use Claude on AWS and I'm a bit lost. Do they all treat PDFs the same?**

No. All three support PDFs on all Claude models, but the APIs and accepted sources differ:

| Offering | APIs with PDF support | Source condition |
| --- | --- | --- |
| Claude Platform on AWS | Messages API, Managed Agents | No base64-only restriction |
| Amazon Bedrock | Messages API, Managed Agents | Base64 sources only |
| Amazon Bedrock (bedrock-runtime) | Messages API | Base64 sources only |

"Base64 sources only" means the PDF has to be supplied as base64-encoded data rather than, for example, as a Files API `file_id`. For Managed Agents with PDFs on AWS, the choices are Claude Platform on AWS and Amazon Bedrock, and only the first avoids the base64 condition.